Error `0xC0000142` at startup would hit PowerShell, git, node and most other tools if UI were turned off for sandboxed commands in an MXC BaseContainer, since they load `user32` or `gdi32`. The Anthropic Sandbox Runtime (srt) therefore leaves UI enabled for each command, which means a sandboxed program is able to show windows on the desktop. It still cannot reach the clipboard or inject input. This known limitation belongs to srt's experimental MXC backend, chosen with `windows.backend: 'mxc'`.